# Worked example: an owner configures Cowork for a Team plan

Priya owns a Claude Team organization whose members see Chat and Cowork as separate options. She works through the Cowork controls one afternoon.

Plugins come first. An owner has four options: require a plugin, install it by default, make it available, or hide it. Priya requires one plugin, makes two others available, and hides a fourth.

Next she opens **Organization settings** and adds company branding to the Cowork home screen, which owners are able to do there.

A colleague asks her to switch on projects so that related tasks can stay together with their own files, links, instructions, and memory. She finds nothing to switch, because projects have no separate admin controls and are available to everyone who has Cowork. She does tell the colleague where the data goes: on the user's computer for local sessions, and with the member's Claude account for sessions in the cloud.

In **Organization settings > Capabilities** she sees that **Allow "Always allow" for connector tools** is off, its default state. The setting governs whether members can skip per-task approval for connector tools that can make changes. Priya leaves it off, knowing that it doesn't cover scheduled tasks or tasks on a member's computer in Automatically approve mode.

Last, a member in the middle of a Cowork conversation asks for a domain to be added to the network allowlist. Priya adds it, and the member reports no difference. Cowork applies network settings when a session is created, so the change can't reach the active conversation. The member starts a new conversation, and the updated allowlist applies.